A wedding-photography agency creates a Slack channel per booking, and a developer wants a card showing each channel's history with Claude from start to finish.

Four Claude Tag events in the Activity Feed supply it, recorded while the Compliance API is on. Setting up a channel or workspace records `ccr_agent_created` and `ccr_agent_slack_binding_created`. A changed setting records `ccr_agent_updated`, and removal records `ccr_agent_deleted`. All four hold the agent ID, the feed's identifier for a channel or workspace, in `agent_id`, so the card groups on that field.

One case looks odd. A request to the Claude Tag API (beta, Claude Enterprise organizations only) can return a channel setup error and still record both setup events, because it set the channel up first. The card should keep those events as a real start.